**Streaming with a plain JSON schema, and streaming binary requests**

A Python developer who has a raw JSON schema and wants to pass it to a streaming call can do so thanks to a change made on 2026-01-13. Release 0.76.0 of Anthropic's Python SDK allowed such a schema to be passed to `messages.stream()`. Streaming binary data in a request also became supported on that date, since 0.76.0 added binary request streaming to the client.